**Review Checklist: A Pull Request Implementing MCP's SEP-2085**

Suppose a contributor opens a pull request to carry out SEP-2085, Governance Succession and Amendment Procedures, the Model Context Protocol (MCP) Process SEP created 2025-12-05. A reviewer can check it against what SEP-2085 said its implementation would be.

1. **Right file.** The change belongs in `docs/community/governance.mdx`, the MCP governance document.
2. **Right content.** Two new sections are added, one named Succession and one named Amendment.
3. **Right position.** Both go after the "Lead Maintainers (BDFL)" section and ahead of the "Decision Process" section, giving this order:

```text
Lead Maintainers (BDFL)
Succession
Amendment
Decision Process
```

4. **Purely additive.** SEP-2085 introduces new procedures and does not alter the governance structures that were already defined, which is why it reports no backward compatibility concerns. A diff that rewrites existing roles has gone beyond the SEP.
5. **No overstated security claims.** SEP-2085 says it carries no direct security implications. If the pull request description mentions security, the accurate wording is that clear succession indirectly helps by keeping responsible stewardship of the project continuous, security-related decisions included.

A reviewer should also remember that SEP-2085 has Final status and stands as a record of the accepted design, so any later governance changes are not shown in it.